**Teaching a workshop tomorrow. Half the room uses Python and half prefers the shell. What's a matching "hello" pair for the Claude Messages API?**

Both versions send the same three things: a model ID, a `max_tokens` limit and one `user` message. In Python, import `anthropic` and call `messages.create`:

```python
import anthropic

message = anthropic.Anthropic().messages.create(
    model="claude-opus-5-6",
    max_tokens=1024,
    messages=[{"role": "user", "content": "Hello, Claude"}],
)
print(message)
```

With the `ant` CLI, the equivalent is:

```bash
ant messages create \
  --model claude-opus-5-6 \
  --max-tokens 1024 \
  --message '{"role": "user", "content": "Hello, Claude"}'
```

Point out the spelling difference: Python uses `max_tokens`, and the flag is `--max-tokens`. The ID `claude-opus-5-6` is Claude Opus 5.6, which requires 30-day data retention unless the organization qualifies for zero data retention (ZDR).